**I'm new to this. When do I pick CSS Grid and when flexbox for a set of cards?**

The deciding question is how many directions need control. According to Anthropic's article "Build responsive web layouts" (October 10, 2025), CSS Grid works better for two-dimensional layouts, where both rows and columns need precise control. Use it when cards must align in both directions, or when items should automatically fill the available space using `auto-fit` and `minmax()`.

Flexbox, the article says, excels at one-dimensional layouts where cards should wrap naturally based on the available width. It adds that Claude can analyze a specific layout's requirements and recommend which of the two fits the design constraints.